**Reading `prefix_binding_mismatch` with `pattern=tool_schema_changed`**

`prefix_binding_mismatch` paired with `pattern=tool_schema_changed` tells a Claude API developer that the definition of a tool already in the conversation was edited after some `thinking` blocks were minted, so those blocks failed the preserved-thinking prefix check. The word covers two kinds of edit: a change to the tool's description and a change to its `input_schema`. A developer who sees it on a Claude Fable 5.1 conversation should compare both fields between requests, because the pattern does not say which one moved.